An IT administrator, Gareth, has been handed the ID of one artifact version from a Claude chat and asked what it is. He does not want to write a program for a single lookup; a quick command in his terminal would do.

The Claude API compliance endpoint "Get artifact metadata" can be called with curl. Gareth puts the version ID in `ARTIFACT_VERSION_ID` and his compliance API key in `ANTHROPIC_COMPLIANCE_API_KEY`, then runs:

```bash
curl https://api.anthropic.com/v1/compliance/apps/artifacts/$ARTIFACT_VERSION_ID \
    -H 'anthropic-version: 2026-10-21' \
    -H "Authorization: Bearer $ANTHROPIC_COMPLIANCE_API_KEY"
```

The key travels as a Bearer token in the `Authorization` header, and the `anthropic-version` header is set to `2026-10-21`. The reply describes that version, including its title and type, but does not contain the artifact's text.